**Handling a key ID your server doesn't recognize**

An identity token from Claude Tag may arrive with a `kid` that your authorization server has not seen. Fetch Anthropic's signing keys again first, and reject the token only after that. In normal operation the server picks the key by `kid` and allows no algorithm other than ES256. All of this depends on network access to `https://identity.anthropic.com`, which hosts the JSON Web Key Set (JWKS) at `https://identity.anthropic.com/agents/jwks.json`, the `jwks_uri` of the discovery document.